Pairing validation in Claude Managed Agents (beta) confirms that an agent's model and its advisor, the model it consults mid-turn, are compatible. Its consequences depend on timing. At agent save, an invalid pair produces a 400 validation error, and session creation applies the same rejection. At the start of each consultation the check runs again, but a pair that has become invalid fails only that consultation while the session carries on. Advisors are unavailable on Amazon Bedrock.